Last spring Lena, an organization owner, entered her own value for a setting in Claude for Government. Now she wants her organization to follow the tenant again. Her workaround has been to look up the tenant's value and retype it at her level whenever it changes.

**Reset to default** removes the need for that. On the Config page, she expands the setting, selects **Reset to default**, and saves. Her value is removed, and the setting returns to whatever the level above provides. If the tenant has set a value, that can be what takes over, so the result is not necessarily the Anthropic default.

The reset touches only her level. Values set at other levels, such as an organization group setting, are unaffected and remain in effect once hers is gone. The expanded setting's chain view shows the value in effect and where it came from.